**Q: Why would one reorder line from the small-business plugin's inventory planner use two different sales rates for the same item? It looks inconsistent to me.**

It is deliberate, and each rate is labeled. When an item is running hot, meaning its 7-day rate is above its 28-day rate, the inventory-planner skill in Anthropic's small-business plugin calculates the run-out on the fast rate, because being late loses the sale. It sizes the order on the slower 28-day rate, because a one-week spike is not a reason to buy a pallet.

The skill's example filter runs out on 5.8 units a day but is ordered on 4.1. An owner who believes the spike is real can say so, and the order gets resized in one step.